The Access Transparency transparency log is a beta feature of Claude Platform that lets an organization check cryptographically that no Access Transparency event was removed or altered after it was committed to the log. The Compliance API serves the two kinds of material needed for the check: signed checkpoints, which are short statements committing to every entry so far, and Merkle proofs, which tie events and earlier checkpoints to a given checkpoint.